Retrieving the operating hours of a Zoom Contact Center queue and changing them require two different OAuth scopes on the `queue_operating_hours` resource. The granular scopes reference of the Zoom plugin for Claude maps retrieval to a `read` action and changes to a `patch` action rather than `update`, which gives these two strings:

```
contact_center:read:queue_operating_hours:admin
contact_center:patch:queue_operating_hours:admin
```